**Merging tool lists can duplicate the browser**

Two modules of an application each contribute tools to one Messages API request, and both add browsing. The combined array now looks like this:

```json
[
  { "type": "browser_toolset_20260801" },
  { "type": "browser_toolset_20260801" }
]
```

The Claude API rejects it with `invalid_request_error`, since a second browser toolset entry isn't allowed. The outcome is identical if one module supplies a different tool called `browser`. Keep a single entry for the browser use tool and nothing else under that name.